To let a schema value be null on Claude Sonnet 5.6, write it as a union: an `anyOf` with two branches, the value's original schema and `{"type": "null"}`. This standard form replaces the `nullable` keyword. The change is needed because, with strict tools or structured outputs, Claude Sonnet 5.6 answers most keywords that JSON Schema doesn't define with a 400 error. Delete those keywords when migrating.

```json
{
  "anyOf": [
    { "type": "number" },
    { "type": "null" }
  ]
}
```